# Timeline of a Comps Build: The Six Steps in the comps-analysis Skill

The comps-analysis skill, part of the market-researcher plugin in Anthropic's anthropics/financial-services repository, teaches Claude to build a comparable company analysis ("comps"), a spreadsheet that sets a group of peer companies side by side. Its workflow has six steps, each with a time estimate.

**Step 1, set up structure (30 minutes).** Headers are created, units and date references are locked in, and cells are formatted blue for inputs and black for formulas.

**Step 2, gather data (60-90 minutes).** Numbers come from S&P Kensho MCP, FactSet MCP or Daloopa MCP if available, and otherwise from Bloomberg or SEC. All raw data goes in as blue text before any formula is written, and sources are recorded in the notes section.

**Step 3, build formulas (30 minutes).** Simple ratios such as margins come first, followed by multiples such as EV/Revenue (enterprise value divided by revenue), and then cross-checks on whether the margins make sense. Work proceeds row by row, and each calculation is tested before the next.

**Step 4, add statistics (15 minutes).** The formula structure is copied across all columns, ranges are verified (B7:B9, not B7:B10), and the quartile logic is checked.

**Step 5, quality control (30 minutes).** This step covers sanity checks, verification of formula references, a search for #DIV/0! or #REF! errors, and a comparison against known benchmarks.

**Step 6, documentation (15 minutes).** The notes section is completed, data sources are added, methodologies are defined, and the analysis is date-stamped.

Alongside these steps, the skill suggests saving templates for reuse, naming files with a version and date such as "Comps_v1_2024-12-15", and having someone else check the formulas.